**Why strip identity tokens out of an agent sandbox?**

*A reviewer flagged the mounted identity token in our agent sandbox. The agent only calls Claude with a Linked billing customer's access token, so what's the risk?*

The risk is impersonation. Through a mounted identity token or a cloud metadata server, code in the sandbox could obtain a JWT that matches your app's client authentication or one of your federation rules. Holding such a JWT, it could authenticate as your app or as one of your service accounts.

For Linked billing, a feature of the Claude Platform OAuth beta, the rule for a sandbox that serves one customer covers both routes: mount no identity token, and allow no access to a cloud metadata server.